With an AWS access key pair, a session token, a region and a workspace ID, curl can fetch a Claude Managed Agents memory store, the workspace-scoped container for agent memories. `--aws-sigv4` signs the request, `--user` supplies the key pair, `x-amz-security-token` passes the token, and `anthropic-workspace-id` names the workspace.

```bash
curl https://aws-external-anthropic.$AWS_REGION.api.aws/v1/memory_stores/$MEMORY_STORE_ID \
    -H 'anthropic-version: 2026-10-21' \
    -H 'anthropic-beta: agent-memory-2026-07-22' \
    --aws-sigv4 "aws:amz:$AWS_REGION:aws-external-anthropic" \
    --user "$AWS_ACCESS_KEY_ID:$AWS_SECRET_ACCESS_KEY" \
    -H "x-amz-security-token: $AWS_SESSION_TOKEN" \
    -H "anthropic-workspace-id: $ANTHROPIC_AWS_WORKSPACE_ID"
```

This form of the beta Retrieve a Memory Store call is the one for Claude Platform on AWS.